# How to expose an MCP tool parameter as an HTTP header

An MCP server on protocol revision 2026-07-28 MAY ask Streamable HTTP clients to copy chosen tool parameters into HTTP headers. The mechanism is the `x-mcp-header` extension property.

**1. Pick a parameter with an allowed type.** Only the primitive types string, integer and boolean qualify, and `number` is not permitted. Integer values MUST stay within JavaScript's safe range, from −2^53+1 to 2^53−1.

**2. Choose the name portion.** The value of `x-mcp-header` fills the `{name}` slot in `Mcp-Param-{name}`. It MUST be non-empty, MUST match the HTTP field-name token syntax (`1*tchar`, RFC 9110 Section 5.1), and MUST be free of control characters such as CR (`\r`) and LF (`\n`). No two values in the same `inputSchema` may match when case is ignored, so `Region` and `region` cannot both be used.

**3. Add the property to the parameter's schema** inside the tool's `inputSchema`:

```json
{
  "name": "execute_sql",
  "description": "Execute SQL on Google Cloud Spanner",
  "inputSchema": {
    "type": "object",
    "properties": {
      "region": {
        "type": "string",
        "description": "The region to execute the query in",
        "x-mcp-header": "Region"
      },
      "query": {
        "type": "string",
        "description": "The SQL query to execute"
      }
    },
    "required": ["region", "query"]
  }
}
```

**4. Check what arrives.** When a client calls `execute_sql` with `{"region": "us-west1", "query": "SELECT * FROM users"}`, the request includes these headers:

```http
Mcp-Method: tools/call
Mcp-Name: execute_sql
Mcp-Param-Region: us-west1
```

The header is a copy, so `region` remains in the body's `arguments`. The `query` parameter has no annotation and therefore travels only in the body.